Everything looked fine until the last screen. A developer preparing a telecom support agent opened his new workspace's details and couldn't find the entry that should name the company's bucket, with launch an hour away.

The workspace has Enterprise Frontier Safeguards (EFS, beta) turned on, on Claude Models on Google Cloud (Anthropic managed). The entry is **Cases, transcripts**, found under **Data retention** after selecting the workspace on the Claude Console's Workspaces page. It should show the organization's bucket.

Two results call for the same response: the entry is missing, or it shows anything other than that bucket. In both, the developer contacts the Anthropic account team before sending real traffic. Objects arriving in the bucket after his test requests don't settle the matter, because those are Sealed Safety Data and don't show that Transcripts or Safety Cases arrive.